Reviewing a colleague's pull request, a platform engineer wants to know how a local HTTP port that feeds Claude Code can tell a script's request from one fired by a website in the developer's browser.

The code under review is a Claude Code channel, an MCP server that pushes outside events into a session. Channels are in research preview, and Team and Enterprise organizations must explicitly enable them. Two TypeScript lines at the top of the HTTP handler block browser-based requests:

```ts
const local = /^(localhost|127\.0\.0\.1)(:\d+)?$/i.test(req.headers.get('host') ?? '')
if (!local || req.headers.has('origin')) return new Response('forbidden', { status: 403 })
```

Each condition covers a different route in. Browsers put an `Origin` header on a POST or a cross-site read, so the header's presence is grounds for refusal. DNS rebinding leaves a `Host` that isn't local, so the pattern accepts only `localhost` or `127.0.0.1`, with an optional port. Either failure returns status 403.